**Which plugin-dev skill supplies validate-settings.sh and parse-frontmatter.sh**

Phrases such as "read YAML frontmatter", "store plugin configuration", "per-project plugin settings", "plugin state files", ".local.md files" or "plugin settings" load a particular skill in Anthropic's plugin-dev toolkit for Claude Code. That skill brings two utility scripts, `parse-frontmatter.sh` and `validate-settings.sh`. Alongside them come two reference documents (real-world-examples and parsing-techniques) and three examples (templates, a create-settings command and a read-settings hook). The skill holding these resources is plugin-settings.